**Q: I just installed Anthropic's Bio-Research plugin and want to use its scvi-tools skill. Is there anything in there that explains how to get my Python environment ready?**

Yes. The scvi-tools skill in the Bio-Research plugin ships with a reference file named `environment_setup.md`, which covers installing scvi-tools and configuring an environment for it. The plugin lives in the GitHub repository anthropics/knowledge-work-plugins, and the file's path there is `bio-research/skills/scvi-tools/references/environment_setup.md`. It walks through four installation options (Conda, pip only, spatial analysis support and MuData support for multiome data), then covers verifying the install, GPU configuration, common issues, Jupyter setup, recommended package versions and the API changes between scvi-tools 0.x and 1.x.